`.last_review_session` and `~/.claude/projects/` are the two places to clean after running `scheduled_review.py`, the Python script of the Claude Cookbook scheduled repository reviewer. The first is the session file in the script's service directory; delete it. The second holds the session transcripts that the Claude Agent SDK wrote during the runs; delete the matching project folder inside it. For a service directory at `/srv/reviewer`:

```
rm /srv/reviewer/.last_review_session
```